**Timeline: a Claude Managed Agents session from first event to stored transcript**

Following one session in order shows how Claude Managed Agents differs from the code it replaces. That code is a loop which posts to `/v1/messages`, executes tool calls locally and appends each result to the history. Managed Agents is in beta, uses the header `managed-agents-2026-04-01`, and takes over most of that loop with managed infrastructure. The client's remaining job is to exchange events, which are typed messages sent to and received from the session.

*Opening.* The client sends a `user.message` event. This is how a session is given its task.

*Middle.* The agent works. If it calls a custom tool, an `agent.custom_tool_use` event reaches the client, and the client runs that tool.

*Finish.* When no work remains, the session emits `session.status_idle`. In the Python SDK, the old and new stopping conditions look like this:

```python
# Messages API loop
if response.stop_reason == "end_turn":
    break

# Claude Managed Agents
for event in stream:
    if event.type == "session.status_idle":
        break
```

In the second form, `stream` is the object opened by `client.beta.sessions.events.stream(session.id)`. The check moves from a field on a response to the type of an event.

*Afterward.* Breaking out of the `for` loop does not erase anything. Sessions are stateful, their history lives on the server, and a transcript remains until you delete it. Managed Agents is not eligible for zero data retention (ZDR), apart from self-hosted Managed Agents under Legacy ZDR, so retention belongs in the migration plan.